**Cache diagnostics shows "Yes (qualified)" rather than "Yes". We're on Legacy ZDR. Allowed?**

Yes, you can use it. On the Claude API, features rated "Yes (qualified)" are permitted under a Legacy zero data retention (Legacy ZDR) arrangement. The qualifier means that the feature retains a minimal, documented set of technical data, and that it does not retain your prompts or Claude's outputs.

For cache diagnostics (`diagnostics` on `/v1/messages`), that data is a fingerprint of cryptographic hashes and token-count estimates, kept briefly for comparison against the next request. Structured outputs has the same rating and caches only the JSON schema, for up to 24 hours since last use. The label describes ZDR only; cache diagnostics is not HIPAA eligible.